**Q: Arguments aren't being substituted into my Claude Code slash command. Where do I start?**

Begin with the placeholders. The plugin-dev command-development testing guide in anthropics/claude-plugins-official says to verify their syntax by searching the command file for the positional placeholder `$1` and for `$ARGUMENTS`:

```bash
grep '\$1' .claude/commands/my-command.md
grep '\$ARGUMENTS' .claude/commands/my-command.md
```

It also suggests testing with a simple command first. One line creates a minimal command file that contains just a label and two positional placeholders:

```bash
echo "Test: \$1 and \$2" > .claude/commands/test-args.md
```

The backslashes stop the shell from expanding `$1` and `$2`, so both placeholders are written literally into `test-args.md`.